**What does the `beta_` in `anthropic_beta_agent` mean for me in practice?**

It marks a resource type that calls a beta API. In the Anthropic Terraform provider, that applies to every `beta_` type, including `anthropic_beta_vault` and `anthropic_beta_deployment`.

You don't have to configure the basic beta headers. Any beta header that every call to that API requires is sent by the provider on its own. You step in only for an additional header, for instance one that a single argument depends on. List that header in the resource type's `betas` argument. Not every type necessarily has `betas`, so check the type's reference page on the Terraform Registry, which gives its arguments and attributes.